**Same version after an automatic restart on Windows**

Claude Desktop can restart itself on Windows and return on its old version with **Relaunch to update** showing once more, which is what happens when Windows refuses the version switch. No automatic retry follows right away. The app attempts the switch again only after its next start, for example when a person quits and reopens it, or after IT installs a still newer version. This concerns `.msix` installs in third-party (3P) deployments that set `disableAutoUpdates` and turn on the automatic restart with `installedUpdateEnforcementEnabled`.